**Q: I've scripted plenty of Claude API calls, but never against Anthropic-managed Google Cloud. What does a full request to see a workspace's rate limits look like there?**

It needs one URL and two headers. This is List Workspace Rate Limits on Google Cloud (Anthropic managed):

```bash
curl https://claude.googleapis.com/v1/projects/$ANTHROPIC_GOOGLE_CLOUD_PROJECT/locations/global/claudeOrganization/invoke/v1/organizations/workspaces/$WORKSPACE_ID/rate_limits \
    -H 'anthropic-version: 2026-10-21' \
    -H "Authorization: Bearer $(gcloud auth application-default print-access-token)"
```

Set `ANTHROPIC_GOOGLE_CLOUD_PROJECT` to your Google Cloud project and `WORKSPACE_ID` to the workspace you want to inspect. The location segment is `global`, and the familiar Claude API path follows `claudeOrganization/invoke`. The bearer value is a Google Cloud access token from `gcloud`, not an Anthropic API key. With no query parameters, the response holds only entries with a workspace-level override, all in a single page because `limit` is omitted.